**Cost per review?**

Generally $15–25 on average, according to Anthropic's March 2026 announcement of Code Review for Claude Code. That range is an average and not a flat fee. Code Review, the feature that dispatches AI agents to find bugs in pull requests (PRs), is billed on token usage, and the cost scales with the size and complexity of the PR. Anthropic notes that the feature optimizes for depth and costs more than lighter-weight solutions like the Claude Code GitHub Action.